Abo Fles, a plugin in the Claude marketplace, sums up how it splits work among Claude models in one phrase of its listing: "Haiku reads, Sonnet checks, Opus builds". The phrase names model families without version numbers and describes the roles the plugin assigns. The listing adds that each task ends with a receipt given in real tokens and dollars.